# Sign-off checklist for a platform's EFS onboarding ticket

Use this list on Claude Platform before closing the ticket for a new end customer. It assumes that Anthropic approved your platform's eligibility criteria for Enterprise Frontier Safeguards (EFS) in writing. EFS is not something every customer can get through you, so a ticket can properly end with an unmarked customer.

**Eligibility**

- [ ] The approved criteria were applied to the customer as the first test.
- [ ] The ticket records the criteria used, the date, and the result.
- [ ] If the customer missed the criteria, Anthropic's eligibility list was checked as well.

**Marking without the list**

To mark a customer is to declare them eligible on their user profile. Doing it without the eligibility list takes all three of these:

- [ ] Anthropic's approval of the criteria is in writing.
- [ ] The customer meets the criteria.
- [ ] The customer has a direct agreement with your platform.

**Creating and marking together (beta)**

- [ ] The create request for the user profile includes the `platform-efs-attestation-2026-11-05` beta.
- [ ] It also includes `policy_attestations`, spelled `policyAttestations` in Java and PHP and `PolicyAttestations` in C# and Go.
- [ ] SDK or CLI callers used the beta create method and passed the beta.

**If the customer ends up without EFS**

- [ ] Someone checked whether Access Transparency is on for the workspace without EFS or for the whole organization.
- [ ] If it is on, the Anthropic account team was asked how to serve the customer before any request went out. Anthropic can refuse these requests because the unmarked user profile isn't approved.